# Onboarding note: what normal caching looks like for a coding agent

New engineers on a coding agent built on the Claude API often ask how much of each prompt should come from the prompt cache. The measure is cache-read share: input tokens read from the cache as a percentage of all input tokens.

Anthropic aggregated first-party usage of the direct API for the 14 days ending August 23, 2026. The unit was the organization-day, counted as an agent loop when its requests carried tool definitions and tool results, its prompts held 9 or more prior tool calls on average, caching was used, and it made at least 10 such requests. Across 303,003 organization-days the median share was 84.2% and the upper quartile was 91.7%.

Coding traffic has its own markers. About 72% of coding organization-days read 80% or more, so an agent below 80% sits in the minority. The top decile for coding read 95.9% or more, slightly above the 94.2% to 94.8% reached by the top decile of support, research, data and other agents. For deep loops, a separate six-hour sample of coding requests with 25 or more prior tool calls split about 92% read, 7% write and under 1% uncached.

A benchmark shows what steady reads are worth in money. Claude Opus 5.5 triage sessions at the default effort, `medium`, with the 5-minute cache and no pauses, averaged $1.02 USD each. Billing every recorded input token at the input price would have made that $6.93 USD, so caching saved 85%, a factor of 6.8. That figure comes from a triage job, not a coding job, and from re-priced tokens rather than an uncached run.